Oumar is writing the backend of a Zoom Team Chat bot for his logistics company and needs the exact call that lets it start talking to Zoom. In the Client Authorization (Chatbot) flow, the backend POSTs `grant_type=client_credentials` to `https://zoom.us/oauth/token` as form-urlencoded content, with an `Authorization: Basic` header of base64-encoded `CLIENT_ID:CLIENT_SECRET`. The Zoom plugin's OAuth flows guide in anthropics/knowledge-work-plugins implements it like this:

```javascript
const getChatbotToken = async () => {
  const response = await axios.post(
    'https://zoom.us/oauth/token',
    qs.stringify({
      grant_type: 'client_credentials'
    }),
    {
      headers: {
        'Authorization': `Basic ${Buffer.from(
          `${process.env.ZOOM_CLIENT_ID}:${process.env.ZOOM_CLIENT_SECRET}`
        ).toString('base64')}`,
        'Content-Type': 'application/x-www-form-urlencoded'
      }
    }
  );

  return response.data; // { access_token, expires_in, scope, token_type }
};
```

The response holds `access_token`, `expires_in`, `scope` and `token_type`. Oumar's backend then sends the access token as a Bearer token on Chatbot API requests, where it is valid for 1 hour.